**The link-review command in the Claude Cookbooks repository**

The Claude Cookbooks, kept in the GitHub repository anthropics/claude-cookbooks, are a collection of code and guides for developers who build with Claude. Among the repository's files is `.claude/commands/link-review.md`, a command file that holds instructions for Claude to follow when it reviews the links in a pull request's changed files. The file opens with frontmatter, a short block of settings between two lines of dashes:

```
---
allowed-tools: Bash(gh pr comment:*),Bash(gh pr diff:*),Bash(gh pr view:*)
description: Review links in changed files for quality and security issues
---
```

The `description` line states the purpose of the command. The `allowed-tools` line lists three entries and no others, and all three are commands of `gh`, the GitHub command-line interface: `gh pr comment`, `gh pr diff` and `gh pr view`. Each of them belongs to the `gh pr` group, which deals with pull requests.

Directly after the frontmatter comes a limit on scope, marked as important: "Only review the files explicitly listed in the prompt above. Do not search for or review additional files." A file that the prompt does not name is therefore outside the review, even if it also contains links.

A second instruction marked as important closes the file and says where the result goes. Claude is told to post the review as a comment on the pull request with this command:

```
gh pr comment $PR_NUMBER --body "your review content"
```

That posting step corresponds to the first entry of `allowed-tools`, `Bash(gh pr comment:*)`.